A freelance translator keeps every deadline in a to-do app and spends part of each morning switching between that app and her chats with Claude. She wonders whether Claude could look at her list directly. Her app is Todoist, and Todoist has a listing in the Claude marketplace at claude.com/marketplace/plugins/todoist. The listing describes the plugin in one line: "Search, complete, and manage your tasks in Todoist." That matches what she wants, since her daily routine consists of finding what is due, ticking off finished jobs and keeping the list in order. To set it up, she opens the Todoist page in the Claude marketplace and uses the "Add to Claude" link, which opens in a new tab.